**Adding a row right above the Claude Code prompt input**

Several mods can show content directly above the Claude Code prompt input without overwriting each other, from v2.1.323 on. Every mod that draws in that strip, called the band, receives a separate row, and the order in which mods run sets the stacking, starting at the top. Returning an element tree from a `ui.render` hook produces the row, while returning `next(e)` leaves the mod with nothing drawn. The filter that targets the band is `{ component: 'AbovePrompt' }`.